The CarGurus app, according to its listing in the Claude marketplace, helps users "translate real-world needs into confident car-buying decisions." The listing says this holds at two stages of shopping for a vehicle: when a person is comparing options and when a person is narrowing down to a shortlist. CarGurus covers both new and used cars.